**Q: How big is one raw 720p frame from the Zoom Video SDK?**

One 720p (1280×720) frame is 1,382,400 bytes, or about 1.3 MB. The Raw Video Capture example in the partner-built Zoom plugin, in Anthropic's knowledge-work-plugins repository, gives the formula for a YUV420 frame in the planar I420 layout as width × height × 1.5 bytes. At 720p, the Y (brightness) buffer takes 921,600 bytes, and the U and V (color) buffers take 230,400 bytes each. The factor of 1.5 comes from one full-resolution plane plus two planes at a quarter of that size.